A product manager for a Claude-powered language tutoring app opens an eval report and sees that the second version scores higher. Nothing on the page says what the developer did, so she asks in chat every time.

The report builder for evals made with `/claude-api build-eval` reads that explanation from `change.md`. Each non-baseline variant directory, such as `v1`, should contain this file, stating what changed and why. Its first non-heading line becomes the variant's one-line description.

```markdown
# Change
Ask the learner's level before correcting grammar.

Beginners were receiving advanced corrections in the baseline.
```

Here the description is "Ask the learner's level before correcting grammar." because the heading line is skipped. When `change.md` is absent, the report's Harness Changes panel, which shows what was edited between variants, has no rationale: the reader sees that a metric moved but not what caused it.